`roles/claude.admin` gives a caller on Claude Models on Google Cloud (Anthropic managed) what the beta Safety Cases API requires, because the role includes the IAM permissions for Safety Cases. Those permissions cover every workspace, so limit who gets them. With the Compliance API turned on and the permissions granted, the caller authenticates with Google Cloud credentials and can test access by listing Safety Cases.